# Start from the storage: matching a backend to a memory tool helper

Where should an agent's memories live? Claude's memory tool leaves that to the application, which maps the `/memories` prefix onto real storage and runs each file operation that Claude requests. The answer, combined with the SDK language, determines how much code has to be written.

**Memories belong on the local disk, and the service is in Python or TypeScript.** Use `BetaLocalFilesystemMemoryTool`. Both SDKs ship it as a finished local-filesystem implementation.

**Memories belong in a database, cloud storage, encrypted files, or a custom layout on disk.** Four SDKs supply a helper that manages the tool interface and the tool-use loop while the application plugs in its storage:

| Language | Helper | How it is used |
|---|---|---|
| Python | `BetaAbstractMemoryTool` | Subclass it |
| C# | `BetaAbstractMemoryTool` | Subclass it |
| TypeScript | `betaMemoryTool` | Use it |
| Java | `BetaMemoryToolHandler` | Implement it |

These helpers are found in the beta namespace of their SDKs, although the tool needs no beta header.

**The service is in Go or Ruby.** Neither SDK has a memory helper, and their examples run the tool-use loop themselves. Plan to write the loop as well as the storage layer.

**The service is in PHP.** The handler is a closure wrapped in the generic `BetaRunnableTool`.

The Go, Ruby, and PHP examples use an in-memory store meant for demonstration. It is there to be replaced, and it omits the path validation that production code requires.

Whatever the backend, two requirements stay fixed. The request includes the memory tool in `tools`, and a handler serves every memory command while turning away any path that is not under `/memories`.